**Writing a script that loops over every service tier in our Claude usage and cost reports to get price per token. Can all tiers go through the same division?**

All but one. Skip rows whose `service_tier` is `priority`. In the Usage and Cost Analytics API, the token cost of those rows reads zero, so dividing the amount from `GET /v1/organizations/analytics/cost` by the count from `GET /v1/organizations/analytics/usage` yields no usable rate for them. To be able to drop them, group both reads by `service_tier` as well as `model`, then remove the `priority` rows before the division. For the rows that remain, the cost amounts are in cents, and both reads need to cover the same date range.